An online furniture retailer has a support assistant in which Claude picks from several hundred tools on demand. The team wants to run the same setup over a nightly backlog of tickets, and is also weighing a move of the assistant to Managed Agents.

The capability they depend on is the tool search tool, which lets Claude search a catalog of tool definitions and load only the ones it needs. It is available on the Messages API at `/v1/messages`, which covers the live assistant. The nightly job is covered too, because the tool search tool can be included in Message Batches API requests.

Managed Agents is the exception: the tool search tool is not available there. To keep using it, the team leaves the assistant on the Messages API and submits the backlog through the Message Batches API.